# Troubleshooting: Claude for Microsoft 365 is missing or sign-in stalls (Claude for Government)

These entries cover Claude for Microsoft 365, the Office add-in that opens Claude in a pane in Excel, Word, and PowerPoint, as deployed in Claude for Government, where it is in early access.

**An assigned user sees no Claude button.**
After an administrator deploys the add-in from the Microsoft 365 admin center, as much as 24 hours can pass before all assigned users have it. Restarting the Office application may also be necessary. Once the add-in arrives, the **Home** tab of the ribbon has a button labeled **Claude**. A second place to look is Office's add-ins window, which lists the add-in under **Admin Managed** with the name **Claude for Government**.

**The pane opens, but there is no chat box.**
A pane that shows a **Log in** button is working as designed. The user has to sign in before Claude opens.

**Selecting Log in doesn't open a browser.**
Normally **Log in** does two things: it displays a short code in the pane, and it opens the Claude for Government sign-in page in the default browser. When no browser appears, the user selects **Continue in browser**, located under the code.

**The pane offers Start over.**
The code has expired. Each code lasts 10 minutes, and the pane presents **Start over** after that time.

**The user is told that Claude for Microsoft 365 is not turned on for their organization.**
The **Claude for Microsoft 365** switch under **Product availability** is off, which is its default. The agency's Claude for Government administrators handle that switch.